An injected directive can reach a commerce agent by two routes, and each deserves its own test case. One is the user's own message, called user-authored injection; the other is text hidden in a product name, a review, or a web snippet delivered through a tool result, called data-plane injection. Both belong with tests for reading another user's data and byte-for-byte checks of regulated language. Anthropic's September 2026 article "A guide to the anatomy of effective commerce agents" groups all of these as safety and brand cases.